A developer building a server-side Zoom integration may need design background, a worked flow, help with an error, or detail on one API domain. Four categories of documentation match those needs: core concepts, complete examples, troubleshooting and references. That four-part library belongs to the `build-zoom-rest-api-app` skill, defined in `skills/rest-api/SKILL.md` of the Zoom plugin, a partner-built Claude plugin in the anthropics/knowledge-work-plugins repository.